Jobs submitted to the Batch API, files uploaded to the Files API and code execution's persistent containers all involve stored state on the Claude API, and each feature's documented policy determines how long that data is kept. Requests to these features go through unless Anthropic's feature eligibility table notes a block. A successful call therefore does not mean coverage: for an organization with legacy zero data retention (Legacy ZDR), that particular data falls outside the arrangement.